**Two adjustable aspects of memory sync on your own infrastructure**

Timing and deletions are what an operator can adjust when Claude Managed Agents (beta) sessions use memory stores inside a self-hosted sandbox. Both belong to the worker that executes tools. A Go developer fills in fields of `environments.EnvironmentWorkerOptions`, a TypeScript developer adds properties to the options object given to the constructor, and a Python developer may use either the constructor or the `client.beta.environments.work.worker()` factory. In all three SDKs the pair is known as the sync interval and delete propagation, and both are options of `EnvironmentWorker`.